**Will a session started yesterday follow today's policy?**

It won't. If an agent in Claude Managed Agents on Amazon Bedrock, a beta offering, is updated today to `always_ask`, a session opened before the update is not affected by it. The same holds for open sessions of a coordinator whose agent list includes that agent. To get the new permission policy enforced, archive each of those sessions and start a new one in its place.